**Q: I assumed I had to configure every group separately for each Claude Enterprise plugin. What applies to a group that I leave alone?**

You don't need to touch every group. Each plugin in your organization's marketplace has an organization-wide installation preference (Installed by default, Available to install, Required or Not available), and every group inherits it by default. Add a group-level override only where a group should differ; it then replaces the org-wide setting for that group's members. The resolution order is the group setting first, then the org-wide setting, then the marketplace default. For instance, if a plugin is "Available to install" org-wide and Engineering's override is "Installed by default," Engineering members get it pre-installed while others add it themselves.